Comparing an enum through its `ToString()` output is ruled out in the Anthropic SDK for C#, since the returned string is JSON and includes the quote characters. A second trap involves values the SDK doesn't recognize: for those, the typed accessor produces an undefined member that cannot be serialized again. Contributors are told by CLAUDE.md in anthropics/anthropic-sdk-csharp to write the check in one of two forms, on the raw wire value or on the typed value:

```csharp
x.Raw() == "wire_value"
x.Value() == Enum.Member
```

`Value()` is the accessor with the undefined-member caveat.